**A small startup sent us their NDA and it has a few problems. I figure redlining their draft is the quickest fix, and that the commercial-legal plugin would say so too. Would it?**

Its guidance points the other way. According to the nda-review skill in Anthropic's claude-for-legal repository, startups will usually take the company's paper, meaning the company's own NDA form. When a startup's NDA has issues, the skill says the fastest path is often "let's use ours" rather than redlining theirs. The words "usually" and "often" are the skill's own, so this is general guidance that won't fit every startup. The skill doesn't draft an NDA, so if the answer is to use the company's paper, the user pulls the form from the company's contract or document system.